A developer at a manufacturing firm inherited a Helm install of the MCP tunnel stack for Claude Enterprise. The tunnel was compromised, and the developer has to work out which Kubernetes Secrets hold its keys and tokens before deleting them.

These are the Secrets and their contents, where CA means certificate authority:

| Secret | Contents |
| --- | --- |
| `mcp-tunnel` | CA and server certificate, stored by setup |
| `tunnel-connect` | Connect token |
| `tunnel-setup` | Setup token |
| `tunnel-ca` | Your own CA |
| `tunnel-tls` | Your own server certificate |

The names in the cluster may differ from the table, since a name changes when you replace a connect token or your own CA. List the actual ones:

```bash
kubectl -n mcp-tunnel get secrets
```

Look for the `mcp-tunnel` Secret and every Secret that your team created for a token, a CA, or a certificate.